**Q: When the ai-governance-legal triage marks a citation `[settled]`, I take it I can skip checking it entirely?**

Not entirely. In the use-case-triage skill from Anthropic's claude-for-legal repository, `[settled]` is one of three tiers for citations that come from the model's own knowledge. It marks stable, well-known statutory and regulatory references that are unlikely to have changed. The skill's examples are GDPR Art. 22 as a concept and the existence of Regulation (EU) 2024/1689 as the EU AI Act.

Even so, the skill says of these references: "Still verify before certifying, but lower priority." The tag moves a citation down your checking queue, behind `[verify]` and `[verify-pinpoint]` items, but it does not remove the check before you certify.